A recruiter who places executives at startups has a spreadsheet with bare entries: some companies, some candidates, a few investors. She wants fuller records for each and asks whether one Claude add-on covers all three kinds.

Harmonic, listed in the Claude marketplace on claude.com, has two enrichment tools and three lookup tools. Enrichment here means adding detail to a company or person from Harmonic's proprietary data.

```
enrich_company
enrich_person
get_companies_by_id
get_persons_by_id
get_investor_by_canonical
```

The two enrichment tools are `enrich_company` and `enrich_person`, one for companies and one for people. The lookups are `get_companies_by_id`, `get_persons_by_id` and `get_investor_by_canonical`. For her spreadsheet, companies and people each have an enrichment tool and a lookup tool, while investors appear in this group only through `get_investor_by_canonical`.